**The second test run looks suspiciously cheap**

Bashir compares two configurations of a recipe-scaling agent on the Claude API, running them back to back with prompt caching on. They share a system prompt, and he worries the later trial is reading a cache that the earlier one filled.

For a fair comparison, the Claude Cookbook guide "Cost Optimization on the Claude API" (August 9, 2026) resets the cache on each trial. It generates a nonce, a unique throwaway value, from Python's `time.time_ns()` and prepends it to the very start of the system prompt:

```python
import time

nonce = time.time_ns()  # once per trial
system = f"[trial {nonce}]\n\n" + SYSTEM_PROMPT
```

The nonce is set once per pass over the eval set, not once per task. Tasks inside a trial share the same prefix, while each new trial begins with a different one. Bashir's configurations then start from equal footing.